A support engineer is on call when a customer reports that the Zoom transcription bot appears in the meeting but never produces any text. The log shows a successful join followed by an error about recording.

The "Transcription Bot (Linux)" guide in the partner-built Zoom plugin for Claude states the requirement behind that error. A Meeting SDK bot needs host/co-host status or a recording token to start raw recording, the step that enables raw data access. The guide's code checks this after joining:

```cpp
SDKError can_record = record_ctrl->CanStartRawRecording();
if (can_record != SDKERR_SUCCESS) {
    std::cerr << "[ERROR] Cannot start raw recording: " << can_record << std::endl;
    std::cerr << "Need: host/co-host OR recording token" << std::endl;
    return;
}
```

When `CanStartRawRecording()` returns anything other than `SDKERR_SUCCESS`, the code logs the requirement and returns. It never reaches `StartRawRecording()` or the audio subscription. Either of the two permissions satisfies the stated need.